**Q: We haven't moved off a Claude 4 model yet. Are those short "working on..." labels during thinking limited to the 5.6 releases?**

No. The feature is called thinking titles, and Anthropic launched it in beta on December 21, 2026 for Claude 4 and later models, so a Claude 4 model qualifies. Thinking titles are short status lines that tell your users what Claude is working on while it thinks.

To get them, send a streaming request, set `thinking.display` to `"titles"`, and include the `thinking-display-titles-2026-12-01` beta header. The titles come in place of the thinking summary, so an interface that displays the summary today will receive status lines there once you change the setting.